There's no undo for attaching your own key to a Claude Platform on AWS workspace that uses the Enterprise Frontier Safeguards beta, and some features switch off as a result. Weigh both effects before saving. If you go ahead, the key must already have been created and registered, since only then can you select it. You pick it on the workspace's Data retention page in the Claude Console, in the setting named **Encryption key**.